**Where should I set the word limit?** The product owner of our Claude Q&A app says "shorter is better, but not at the cost of completeness," and I need a cutoff for the eval.

Consider not setting one yet. That sentence describes a tradeoff, and for a tradeoff a continuous measure that the eval reports is preferable to a hard pass/fail line. Record how long each answer is and look at that next to how complete it is. A threshold can always be applied to those numbers later, once you've seen them. The reverse isn't possible: a binary grade throws away the shape of the tradeoff, so an answer slightly over the limit and one far over it both show up as the same "fail."